A bookkeeper trying out delegation to AI is torn between two first projects: an unfamiliar market analysis his boss mentioned, or the monthly expense reconciliation he has done for years. For new users of Claude Cowork, the task-delegation workspace in the Claude desktop app, Austin Lau of Anthropic recommended in June 2026 starting with a real task they know well. That points to the reconciliation. Lau gives three reasons. The user sees immediately where Claude is strong, notices where it needs context from them, and already knows what "good" looks like for that task. Since the bookkeeper knows how a correct reconciliation should look, he can judge the output himself. In practice, he opens the Claude Cowork tab, gives Claude last month's files, and describes the finished sheet he expects.